**Code review: a landing page checked against the `<frontend_aesthetics>` prompt**

A team generates HTML pages through the Claude API and wants to judge a stylesheet by the standards of Anthropic's sample `<frontend_aesthetics>` system prompt, a snippet that steers Claude toward distinctive frontend design. This is the draft under review:

```css
body {
  font-family: Roboto, Arial, sans-serif;
  background: #ffffff;
}
.hero {
  background: linear-gradient(purple, white);
}
.button { color: #6b21a8; }
.link { color: #6b21a8; }
```

*Fonts.* Roboto and Arial both sit on the prompt's list of overused families, together with Inter and system fonts. Swapping in Space Grotesk would not settle the comment, because the prompt cites that font as a choice the model keeps converging on across generations. A distinctive typeface suited to this product is needed.

*Color scheme.* A purple gradient over white is the cliché that the prompt calls out by name. The prompt wants one cohesive aesthetic, built on dominant colors with sharp accents instead of a timid palette spread evenly across the page. IDE themes and cultural aesthetics are its suggested sources of inspiration.

*Repeated values.* The same hex code appears twice. The prompt asks for CSS variables so that colors stay consistent.

*Background.* A flat white body has no atmosphere or depth. Layered CSS gradients, geometric patterns, or effects that match the overall aesthetic are the alternatives that the prompt offers.

*Motion.* The draft has none. Since this is plain HTML, the prompt gives priority to CSS-only animation; for React it would point to the Motion library when available. The recommended place to spend effort is a single well-orchestrated page load, with reveals staggered by `animation-delay`, which the prompt rates above micro-interactions scattered around the page.